Matteo teaches evening programming classes and projects VS Code onto a screen. When Claude Code works on an exercise, the chat fills with tool activity, and his students lose track of the actual answers. He wants the clutter hidden but still available when someone asks what happened.

Focus view, added to Claude Code's VS Code extension in 2.1.221, does this. It is a toggle in the chat menu that hides tool activity behind an expandable summary for each turn. A live indicator shows the tool that is currently running, so the class can still see that work is under way.

Matteo can also switch it with `Ctrl+Alt+F` or by running the "Claude Code: Toggle Focus view" command. When a student is curious, he expands that turn's summary.